`params` in a Claude batch request holds the Messages API fields, and it sits beside `custom_id`. For a retry of a refused request with the Anthropic Python SDK, `custom_id` and the prompt stay as they were while `model` names a different model. Anthropic's example picks `claude-opus-4-8` with `max_tokens` 1024. Here `entry` is a refused result, `prompts` maps IDs to prompts, and `retries` collects the rebuilt requests. A non-empty list is submitted as a new batch that has its own `id`.

```python
retries.append({
    "custom_id": entry.custom_id,
    "params": {
        "model": "claude-opus-4-8",
        "max_tokens": 1024,
        "messages": [{"role": "user", "content": prompts[entry.custom_id]}],
    },
})

if retries:
    batch = client.messages.batches.create(requests=retries)
    print(batch.id)
```